**Questions and answers on "Don't let infrastructure slow down your agent build"**

*Who wrote it, and what does it argue?*
Alexander Bricken wrote the Claude Platform article, dated December 14, 2026, for Notes from the Field. In that series, Anthropic forward deployed engineers and technical deployment leads pass on best practices from real customer deployments. The article holds that data, access and infrastructure block enterprise agent projects more often than the difficulty of building the agent does.

*What kinds of work do agents on Anthropic's public API do?*
Anthropic studied nearly a million agent tool calls on its public API earlier in 2026. Software engineering accounted for almost half of them, while finance, sales and customer service were only a few percent each.

*Why is an agent harder to test than a single LLM call?*
One call yields an output that can be compared with an expected one. A workflow's path is set in code, so the same comparison works for each step. An agent takes many steps that act on systems, so the test must provide tools to call, data behind the tools, and a way to check what changed.

*What happens if a system has no API?*
The agent then has no tool to call in a production environment. The system's owner is responsible for exposing access, and depending on the organization this can take months.

*Is API access enough?*
Capacity matters too, and in Anthropic's experience it is frequently overlooked. Most internal systems are built for humans. Their servers are rate limited at levels that usually suit a person clicking but aren't set to support multiple concurrent tool calls from agents.